**Getting the first Claude API call traced from Java**

Suppose a Java application should record OpenTelemetry spans starting with its very first request to the Claude API. Ordering is what matters: the tracing setup has to be finished by the time that request goes out through the Anthropic Java SDK. The piece that must already be in place is the tracer provider, the OpenTelemetry component that produces spans. It can be built with `SdkTracerProvider.builder()` and registered by passing it to `setTracerProvider(...)` on `OpenTelemetrySdk.builder()` and finishing with `buildAndRegisterGlobal()`.